# Questions and answers: reading and writing comfortably in Claude Code

**Can I follow a Claude Code conversation in VS Code with a screen reader?**
Yes. Claude Code 2.1.236 (August 19, 2026) brought screen reader support to the transcript in VS Code. Replies, permission requests, errors and status changes are announced live, and each turn has a heading, so you can move through the conversation turn by turn.

**Replies start with a lot of introduction. Can I get the result first?**
Choose the "Concise" output style, which has been built in since 2.1.237 (August 20, 2026). You will find it in `/config` under Output style. Claude then opens with the outcome and omits preamble and narration.

**Does "Concise" mean less careful work?**
No. The style changes how the work is reported, and the work is carried out just as thoroughly.

**Is there spell checking for what I type?**
There is an optional `spellcheck` setting, introduced in 2.1.235 (August 18, 2026). It underlines misspelled words in the prompt input as you write. The checking uses a tool you have installed, which can be `aspell`, `hunspell` or `ispell`.

**What happens if I misspell a slash command and press Enter?**
Claude Code tells you about the typo and does not run a guess. Before 2.1.236 it ran the nearest fuzzy match. The same report appears for a command that is unavailable in the current session.

**Do I now have to type every command in full?**
No. A prefix or an alias of a command still runs as before.